**When to contact Anthropic about tenant administrators**

Contacting Anthropic is the recovery route in Claude for Government when the tenant administrator list has a single person on it and that person becomes unavailable. It applies when the sole administrator leaves the agency and when they lose access to their account. In either case, the agency contacts Anthropic to have a new tenant administrator appointed.